**What setting a Plugin gets when it has none**

A Plugin in an organization-owned marketplace that lacks its own installation setting falls back to one chosen for the whole marketplace, applying across the organization: `required`, `auto_install`, `available` or `not_available`. The Claude API's List Plugin Marketplaces endpoint, open to Claude Enterprise organizations, reports that fallback in `default_installation_preference`. For a personal marketplace belonging to a member, the response shows null in that field instead of one of the four values.